A one-time export of the user's own data is all that a claude.ai account gives away when its history is imported by sign-in into Claude Desktop on third-party (3P). A person who wonders what access the desktop app receives can rely on that limit, since it is the only permission granted. The grant happens in the browser, on the claude.ai prompt where the user clicks **Authorize** to let Claude Desktop Import connect to the account.